To have Claude Code's `/rewind` undo a forked skill's file edits like any other edit, the skill has to change your working tree during your own turn, which means running in the foreground. Background execution is the default, and in that mode rewinding restores only files Claude had already edited in your conversation. Apart from a few situations that force the foreground anyway, the way to get it for a skill with `context: fork` is the setting `background: false`.